Claude in Chrome and Claude in M365 are additional surfaces, meaning places where Claude can be used, and a user installs them. The Claude Academy course "Introduction to Claude Cowork" advises picking the one that aligns with where most of the user's real work happens. After installing that surface, the suggested next step is to use it on one task.